**Q: Before I add encoding work to my raw screen-share handler in the Zoom Video SDK: that code executes on the SDK's thread, so I have to keep it from blocking. Have I got that right?**

Yes. According to the Zoom plugin's Video SDK screen-share guide for Windows (in the `anthropics/knowledge-work-plugins` repository), the processing of raw share frames delivered through the raw data pipe runs on the SDK thread, and that code must not block. The guide's frame-processing function carries the note directly:

```cpp
static void ProcessShareFrame(YUVRawDataI420* frame) {
    // Your frame processing logic
    // Note: This runs on SDK thread - don't block!
}
```

The same guide also says that share frames can be large (1080p, 4K) and should be processed efficiently or queued for asynchronous processing.